**Workspace and AWS region for EFS**

An EFS workspace on Claude Platform on AWS should be newly created, even if your organization has workspaces already. EFS stands for Enterprise Frontier Safeguards and is in beta. Anthropic recommends setting the workspace's **AWS region** to `us-east-2` to avoid network transfer costs. That value isn't required, but the region you pick can't be changed later.